**Q: Which Anthropic-specific headers does the Claude Tag detach request take, and what values should I use?**

The beta Detach Bundle endpoint for Claude Tag in the Claude API lists two headers, both marked optional. `anthropic-version` is a string, and `anthropic-beta` is an array of AnthropicBeta values. Anthropic's example request for `DELETE /v1/organizations/claude_tag/bundles/{bundle_id}/targets/{target_id}` sends both of them:

```
anthropic-version: 2026-10-21
anthropic-beta: experimental-claude-tag-2026-10-21
```

That example also authenticates with an `Authorization: Bearer $ANTHROPIC_API_KEY` header. Copying these values reproduces the example call for detaching a Bundle from a Slack channel or Slack workspace.